Lena, a teaching assistant, has the keys sorted for her class's Agent Battle event server (from the Claude Managed Agents Minecraft workshop in anthropics/cwc-workshops). She wants to know which other settings she must fill in and which she can skip.

One environment variable is required: `MC_SEED`, the event's shared world seed. One is recommended: `PUBLIC_URL`, the server's own public base URL, used in the join panel and the share block.

The rest are optional:

- `EVENT_NAME` is the display name on the cast view, the projector page, for example `"Agent Battle — Tokyo"`.
- `PORT` is the listen port, 8888 by default.
- `DATA_DIR` is where the board snapshot lives, `./data` by default, and a volume should be mounted there.
- `REPO_URL` and `REPO_DIR` are shown on the join panel and the QR code.